**I closed the tab after adding a webhook endpoint for Claude Managed Agents. I can look the signing secret up again later, right?**

You can't view it again: the secret is shown a single time, when the endpoint is created. It is a 32-byte value that starts with `whsec_`, and you need it to verify deliveries, so copy it into secure storage as soon as it appears. A newly added endpoint comes with its own secret.

With the secret in hand, put it in the environment variable `ANTHROPIC_WEBHOOK_SIGNING_KEY`. The Python SDK client reads it from there for this beta feature:

```python
import anthropic

client = anthropic.Anthropic()  # reads ANTHROPIC_WEBHOOK_SIGNING_KEY from env
```